Two secrets, one shell profile: a developer at a music-streaming service was issued both kinds of key for Claude's Compliance API and exported them under the same variable name, so the second replaced the first.

Each key type has its own name. A Compliance Access Key, created in claude.ai, goes in one variable, and a Console Admin API key, created in the Claude Console, goes in another:

```bash
export ANTHROPIC_COMPLIANCE_ACCESS_KEY=sk-ant-api01-...
export ANTHROPIC_ADMIN_KEY=sk-ant-admin01-...
```

The distinct second name keeps the Admin API key from overwriting the Compliance Access Key when both are provisioned. Anthropic's cURL examples for the Compliance API read the key from `$ANTHROPIC_COMPLIANCE_ACCESS_KEY`. To call the Activity Feed, the API's record of organization activity, with the Admin API key, the developer substitutes `$ANTHROPIC_ADMIN_KEY` in the command. That key reaches the feed only if it was created while the Compliance API was on.